# Onboarding notes: quirks of Claude Sonnet 5.5 and Claude Haiku 5.5 in our model router

Our router calls the first-party Claude API and sends most traffic to these two models. New engineers should know four rules before editing it.

**Both accept mid-conversation changes; Claude Sonnet 5 does not.** Mid-conversation system messages, mid-conversation tool changes (beta) and turn-scoped `clear_at` system messages (beta) run on the same thirteen models: Claude Sonnet 5.5 and 5.6, Haiku 5.5, Opus 4.8, 5, 5.5 and 5.6, Fable 5, 5.1 and 5.2, and Mythos 5, 5.1 and 5.2. Never route such a conversation to Sonnet 5.

**Per-message `effort` has a shorter list.** A system message's `output_config` can set effort once the request sends beta `mid-conversation-output-config-2026-07-01`. On the Claude API and Vertex AI, any organization that sends the header can use it. Opus 4.8, Fable 5 and Mythos 5 are absent: the list is Claude Opus 5, 5.5 and 5.6, Sonnet 5.5 and 5.6, Haiku 5.5, Fable 5.1 and 5.2, and Mythos 5.1 and 5.2. Claude Platform on AWS omits the Mythos models.

**Thinking must be on for per-message `effort` with our two models.** Pairing it with `between_tools` on Claude Sonnet 5.5 yields a 400. Pairing it with `disabled` on Claude Haiku 5.5 does the same.

**`thinking.display: "updates"` splits the pair.** Claude Sonnet 5.5 supports it with adaptive thinking, and Haiku 5.5 is not listed. The remaining models are Sonnet 5.6, Opus 5.5 and 5.6, Fable 5, 5.1 and 5.2, and Mythos 5.1 and 5.2. The request needs beta `thinking-display-updates-2026-08-18`; otherwise the API treats `"updates"` as an unknown `display` value and rejects it. This beta also exists on Claude Platform on AWS, Amazon Bedrock, Vertex AI and Microsoft Foundry, each with its own way of passing the value.